An analyst at a retail chain has a Plugin of her own, and the company's Claude administrator tries to clear an installation setting for it with the same request he uses for the company's Plugins. He receives a 404 even though the ID begins with `plugin_` and is typed correctly.

Ownership explains the result. The Remove Plugin Installation Setting endpoint in the Claude Enterprise Plugins API, `DELETE /v1/organizations/plugins/{plugin_id}/installation_settings/{target}`, removes settings only from organization-owned Plugins. For a member-owned Plugin such as the analyst's, it responds with 404. The administrator should limit these requests to Plugins that the organization owns. Even then, a 404 can still appear when the chosen target, either `organization` or an RBAC Group's ID, holds no installation setting of its own.